**A sign-in address that depends on managed MCP server headers in Claude Desktop**

A sign-in address on a different scheme, host or port from a managed MCP server stopped receiving that server's configured headers with Claude Desktop's 2026-12-04 release, v18.35363.2, and with 18.35363.0, which many computers got first. Two fixes exist, and one should be in place before devices update: move the address to the scheme, host and port of the server's `url`, or exempt the address at the gateway. The restriction applies to `headers` and to `headersHelper` output in each `managedMcpServers` entry.